During a design review, a junior engineer proposes limiting an agent's file access and skipping network limits to save setup time. A colleague suggests the reverse. Their manager asks whether either half is enough.

Anthropic Sandbox Runtime (`srt`) answers no through its dual isolation model, which holds that effective sandboxing requires both filesystem and network isolation. The README gives a reason for each. Without file isolation, a compromised process could exfiltrate SSH keys or other sensitive files. Without network isolation, a process could escape the sandbox and gain unrestricted network access. In practice the team configures both in `~/.srt-settings.json`: the `filesystem` object holds read and write rules such as `denyRead` and `allowWrite`, and the `network` object holds `allowedDomains` and `deniedDomains`.